**Worked example: mapping an app's features to Zoom Windows Meeting SDK interfaces**

Suppose a developer is planning an app on the Zoom Windows Meeting SDK with a mute button, remote camera control, in-meeting chat, recording and an AI Companion smart summary. The singleton hierarchy guide in the partner-built Zoom plugin, found in Anthropic's knowledge-work-plugins repository, gives the position of each interface in the SDK's tree of singletons. Every path here begins at `IMeetingService`.

The mute button is the shortest case. Audio is muted through `IMeetingAudioController`, whose getter is `GetMeetingAudioController()`. It is a leaf, so no helper lies beneath it.

Camera control takes one more step. The developer obtains `IMeetingVideoController` with `GetMeetingVideoController()` and continues to `IMeetingCameraHelper`, the interface that the guide names for controlling a remote camera.

Chat and recording map to `IMeetingChatController` and `IMeetingRecordingController`. Like the audio controller, both are cross-platform leaves. If the app grows, the rest of that group is equally one step from the meeting service: `IMeetingShareController`, `IMeetingParticipantsController`, `IMeetingWaitingRoomController`, `IMeetingWebinarController`, `IMeetingRawArchivingController`, `IMeetingReminderController`, `IMeetingEncryptionController`, `IMeetingConfiguration` and the utility `IListFactory`.

The summary feature needs care, because two helpers have similar names. `GetMeetingAICompanionController()` gives `IMeetingAICompanionController`, which has three Level 3 helpers. `IMeetingSmartSummaryHelper` is deprecated. `IMeetingAICompanionSmartSummaryHelper` carries no deprecation mark, and neither does the third helper, `IMeetingAICompanionQueryHelper`.